**Building a bake-off across the version 5 generation**

Before launching an agent that plans stage layouts for touring bands, Dele wants to give the same venue brief to every version 5 model available to him and compare the plans. He needs the exact identifiers for his test matrix.

His agent runs on Claude Managed Agents, Anthropic's beta agent harness, which supports thirteen version 5.x models:

| Family | Model IDs |
| --- | --- |
| Fable | `claude-fable-5-2`, `claude-fable-5-1`, `claude-fable-5` |
| Mythos | `claude-mythos-5-2`, `claude-mythos-5-1`, `claude-mythos-5` |
| Opus | `claude-opus-5-6`, `claude-opus-5-5`, `claude-opus-5` |
| Sonnet | `claude-sonnet-5-6`, `claude-sonnet-5-5`, `claude-sonnet-5` |
| Haiku | `claude-haiku-5-5` |

The model is part of the agent definition, alongside the system prompt and tools. Dele can create one agent per model, start a session (a running instance) for each, and send the brief as a user event.